**Q: My app on the Zoom Meeting SDK has to let a host see who's there, let people in, and handle panelists. Which interfaces should I look at?**

That work is spread over three cross-platform controllers, each fetched from the meeting service. The Zoom plugin's singleton hierarchy guide (anthropics/knowledge-work-plugins) describes them as follows.

For people in the meeting, `GetMeetingParticipantsController()` returns `IMeetingParticipantsController`, which covers the user list, renaming, removing and roles. For people waiting to enter, `GetMeetingWaitingRoomController()` returns `IMeetingWaitingRoomController`, which admits or denies users and holds waiting room settings. For webinars, `GetMeetingWebinarController()` returns `IMeetingWebinarController`, which provides webinar-specific controls and panelists.